Five agents divide up the work in one Claude marketplace plugin. Searching enterprise platforms falls to discover-brand. Brand documents are analyzed by document-analysis and sales call transcripts by conversation-analysis. Writing sales and marketing content that follows the brand is the task of content-generation, and checking against brand standards is done by quality-assurance. All five come with the Brand Voice plugin.